A result more than 15% below plan needs immediate attention, as does any covenant breach risk, and both are marked Red. A shortfall of 5-15% earns a Yellow flag so that it can be discussed, while a figure within 5% of plan is Green. These thresholds for portfolio company performance are set by the portfolio-monitoring skill in the anthropics/financial-services repository on GitHub.